**PHP here. What should my handler do with `RefreshOnHoldException`?**

Don't retry in it. In Anthropic's full Linked billing refresh sample (Claude Platform OAuth, beta), `refreshConnection()` fails with `RefreshOnHoldException` when a refresh token must not be sent again, and every later call for that customer fails too. C# and Java use the same exception name, while Python, TypeScript and Go use `RefreshOnHoldError`.

First look at the exception's `newTokens` (`new_tokens` in Python, `NewTokens` in C# and Go). If it's set, only the secret-store write failed, and those are the tokens to store. Otherwise, read the stored record, which keeps `onHold` and `holdReason` (`on_hold` and `hold_reason` in Python) so that you can tell why the hold was set.